Two runtimes in Claude for commerce, the one built on the Messages API and the one built on the Claude Agent SDK, share the same list of places to run. Each works against the Claude API, Amazon Bedrock, Claude Models on Google Cloud (Google managed), or Microsoft Foundry, and each can also go through your own gateway. Claude for commerce is an open-source blueprint for shopping and merchant agents. Its third path, Claude Managed Agents, runs on the Claude API.